After pasting a vendor's URL and key into the Claude Console, a developer of a real-estate listing writer sees that no traces are arriving. The error shown is a bare HTTP status number.

The Claude API delivers OpenTelemetry spans to a *destination*, the OTLP endpoint of an observability platform. When a delivery fails, the **Delivery** column reads **Failing**, and hovering shows the error. Three statuses point at the destination's settings:

| Error | Likely cause |
| --- | --- |
| HTTP error (status 401) | Wrong authentication header |
| HTTP error (status 403) | Wrong authentication header |
| HTTP error (status 404) | Wrong path in the **OTLP endpoint URL** or the **Traces endpoint URL** |

For a 401 or 403, the developer rechecks the authentication header's name and value. A 404 calls for comparing the URL path with what the vendor expects. Changes are made on the destination's page and applied with **Save**.